**Q: I just spent twenty minutes doing a task with Claude, and now I want it saved as a skill in the Small Business plugin. I assume it'll start by asking me to explain my whole process from scratch?**

It isn't supposed to. The gotchas file of the build-agent skill, part of Anthropic's Small Business plugin, lists re-interviewing as a failure, because asking you to describe a process you just walked through together signals that none of it was being paid attention to.

Claude is told instead to state back the sequence of steps and the rules it picked up from your corrections, then ask you to confirm: "Here's what I think this is: [the sequence, the rules picked up from the corrections]. Right?" The principle behind this is worded as: "The transcript is the specification. The corrections are the business rules."